**Research preview tunnel: check before adding a server**

A research preview tunnel in claude.ai can be recognized from its own page. One of three signs is enough: the page carries a **Beta** badge, it shows **Beta token**, or it has no **Connect tokens** section. Anyone who has such an MCP tunnel and plans to add another MCP server in Claude Enterprise should read the guidance on upgrading from research preview first.